# Troubleshooting: "MCP endpoint not found" in Claude Code

**Symptom.** You select an HTTP Model Context Protocol (MCP) server in the `/mcp` panel of Claude Code and see:

```text
MCP endpoint not found at <origin>. Check the URL in your MCP config.
```

**Cause.** The server answered with `404 Not Found`. The message names only the origin of the URL, such as `https://mcp.example.com`, so a wrong path isn't visible in it.

**Older wording.** Before v2.1.219, the message showed the path along with the origin. Before v2.1.191, the same `404` appeared as a generic `Error POSTing to endpoint` with no URL at all.

**Fix.**

1. Run `claude mcp get <name>` to print the full URL as configured.
2. Compare its path with the MCP endpoint path in the server's documentation.
3. Delete the entry with `claude mcp remove <name>`.
4. Add the server again with the correct URL, for example:

```bash
claude mcp add --transport http sentry https://mcp.sentry.dev/mcp
```

**If the add step says the server already exists.** An entry with that name is still registered at the same scope, the level at which the server's configuration is stored. Remove it first or pick another name. When `remove` answers `exists in multiple scopes`, state which copy to delete:

```bash
claude mcp remove claude-code-docs --scope local
```

**Confirming reachability.** To check that your machine can reach the URL at all, request it directly:

```bash
curl -I https://mcp.sentry.dev/mcp
```

In PowerShell, run `curl.exe`, which calls the real curl binary and avoids the `Invoke-WebRequest` alias. A `404` from curl still confirms that the server is up, because many MCP endpoints answer only POST requests.